Staring at an empty file, a computer science student needs to begin the class that will hear back from Zoom after her Windows program authenticates. She doesn't know what belongs at the top. The Windows Meeting SDK guide in the partner-built Zoom plugin (anthropics/knowledge-work-plugins) supplies a header template named `AuthServiceEventListener.h`, which opens like this:

```cpp
#pragma once
#include <windows.h>
#include <cstdint>
#include <auth_service_interface.h>
#include <iostream>

using namespace ZOOM_SDK_NAMESPACE;

class AuthServiceEventListener : public IAuthServiceEvent {
```

The template starts with `#pragma once`, then includes four headers in this order: `<windows.h>`, `<cstdint>`, `<auth_service_interface.h>` and `<iostream>`. The third is the SDK header that declares `IAuthServiceEvent`, the authentication event interface that the listener inherits from. The line `using namespace ZOOM_SDK_NAMESPACE;` comes after the includes and before the class definition. She can copy these lines as they stand and fill in the class body beneath them.